**How quickly does Opsin show results for Claude Enterprise?**

*I expected weeks of data collection before a governance tool tells us anything useful about Claude. Is Opsin like that?*

No, Opsin surfaces findings within 24 hours. Its integration with the Claude Compliance API, the interface through which security platforms monitor Claude activity, provides AI risk and agent governance for Claude Enterprise. It brings up data oversharing, risky user behavior, and agent sprawl. To support root-cause remediation, Opsin uses a context graph that connects identity, data, and model. Setup begins with your organization's Primary Owner, the only role that can enable the Compliance API. Create an access key afterward and follow the Opsin setup guide.